`/usage-credits` in Claude Code opens a different page depending on your role. For a Pro, Max, or Ultra subscriber, it opens **Settings > Usage** on claude.ai in the browser, where the **Usage credits** section lets you switch usage credits on or off and view your credit balance, this month's spend, and your monthly spend limit. For a Team or Enterprise member who has billing access, it opens the organization's usage settings, **Organization settings > Usage**, in the browser.